**Isn't AfterShip Channels for TikTok Shop only about listings and inventory? I assumed I'd have to look elsewhere to find influencers.**

That assumption is mistaken, according to the plugin's listing in the Claude marketplace. AfterShip Channels for TikTok Shop also covers affiliate promotion, meaning promotion of a seller's products by creators and influencers. The listing names three things it helps with there: discovering relevant creators and influencers, finding the right partners for a seller's products and video content, and preparing creator outreach. It presents these as a native part of the seller's AI workflow. Note the wording on the last item, which speaks of preparing outreach to creators.